A data engineer has written his own ask rules in Claude Code so that certain tools need his approval first. He installs a mod, watches it call one of those tools, and sees no approval prompt. He wonders how he can stop a call he does not want.

Claude Code 2.1.321 changed the tool calls that mods make themselves, through `$.tool.call` and `$.mcp.call`, so that they raise no permission prompt. This is true even under a user's own ask rules, and it is also true in `dontAsk` and `-p` runs. Two controls remain in force: deny rules and organization policy still apply to those calls. An ask rule will not pause a mod's own call in 2.1.321, so for a tool he wants kept out of a mod's reach, he relies on a deny rule.